**Policy JSON for STS identity tokens?**

*Outbound federation is enabled on the account. ECS task, calling the Claude API via Workload Identity Federation. What policy do I need, and where does it go?*

The account flag is one step, and the workload's own permission is another. Attach the following policy to the IAM role that your ECS task runs as. For a Lambda function or an EC2 instance, attach it to the role that function or instance runs as.

```json
{
  "Version": "2012-10-17",
  "Statement": [
    {
      "Effect": "Allow",
      "Action": ["sts:GetWebIdentityToken"],
      "Resource": "*"
    }
  ]
}
```

It allows the role to call AWS STS `GetWebIdentityToken`, which returns the AWS-signed OIDC token that the workload exchanges to authenticate to the Claude API.